Denise runs a youth mentoring nonprofit, and every spring she spends several weekends copying numbers from spreadsheets into a document that she hopes will persuade funders to renew. The result proves that the program ran, but it reads like a ledger.

Claude fits this job. It can write an impact report, meaning a document that shows what a program achieved, by turning raw program data and participant outcomes into a narrative with data visualizations, stakeholder-specific insights and success stories. Because Claude combines data analysis with narrative development, the report can both prove impact and inspire continued support from donors, boards and funders. Claude Academy lists this use case as "Write an impact report" and puts it at about 15 minutes in Claude. Denise describes the task, uploads her program data, and checks the critical metrics against her own records before sending anything out.